A consultant writing setup notes for a client needs the exact names of the tools that Claude gets from one add-on. She knows it offers 180+ connectors and expects a very long list.

The add-on is AnythingMCP, the Claude marketplace plugin that turns business APIs into tools Claude can use, and its listing names eight tools:

```
anythingmcp_describe_tool
anythingmcp_get_configuration_url
anythingmcp_get_workspace_guide
anythingmcp_list_connectors
anythingmcp_run_read_tool
anythingmcp_run_write_tool
anythingmcp_search_tools
kg_how_to_obtain
```

Seven of the eight names begin with the prefix `anythingmcp_`. The exception is `kg_how_to_obtain`, which she should take care to include even though it looks different. None of the eight is named after an individual connector such as Etsy or DATEV. Two similar names, `anythingmcp_run_read_tool` and `anythingmcp_run_write_tool`, are separate tools and need separate entries in her notes.